A warehouse dashboard exposes an HTTP endpoint that receives notifications about its agent runs. The developer has started writing a signature check and a set of JSON structs by hand, so that the handler acts only on notifications that are authentic.

These notifications are Claude Managed Agents webhooks, and the Go SDK handles both jobs in a single beta call. `client.Beta.Webhooks.Unwrap` takes the raw request body and the request headers, verifies the signature using `ANTHROPIC_WEBHOOK_SIGNING_KEY`, and parses the event:

```go
event, err := client.Beta.Webhooks.Unwrap(rawBody, r.Header)
if err != nil {
    panic(err)
}
switch event.Data.Type {
// one case per webhook type the dashboard handles
}
```

Here `rawBody` is the body of the incoming request and `r.Header` is its header set. After the error check, the handler decides what to do by switching on `event.Data.Type`, which identifies the kind of event that was delivered.